**Is there a migrate button somewhere in Claude Security? I'd like to bring over an old project myself.**

The move to the new Claude Security experience has ended; most projects were moved automatically before the earlier version was retired on November 23, 2026. For a project that wasn't moved, you can create a new project for the same repositories. It starts without the findings from the earlier version, and its setup and scans are charged at token cost. If you need those old findings, creating a new project won't bring them back, so contact your account team or Support by January 12, 2027. Claude Security is in beta on Enterprise plans.